**Live the moment the dialog box is confirmed**

For an organization that pays for API usage through Anthropic's invoices and buys no prepaid credits, there is no gap between publishing a Linked billing app and having it live, because no review takes place. Any eligible customer can link to a live app, so finish testing and set up client authentication beforehand. In the Claude Platform OAuth beta, the trigger is a pair of clicks in the Claude Console: **Publish app**, then **Publish app** in the dialog box.